`client.beta.organization.workspaces.members` is the nested Python SDK accessor that controls membership of one workspace in the Claude Admin API. Its methods are `add`, `list`, `update` and `remove`. The workspace is identified in the REST path, `/v1/organizations/workspaces/{id}/members`. In the `ant` CLI the nesting is written with colons, giving `ant beta:organization:workspaces:members add|list|update|remove`. This resource is distinct from `client.beta.organization.users`, which covers members of the organization as a whole.